**Form Design & Copy: previews, flows, accessibility and tests**

Form Design & Copy, listed by Automations.app in the Claude plugin marketplace, does four things beyond writing form text, according to its listing. It creates responsive HTML previews of forms, designs multi-step flows, and improves mobile accessibility. It also plans A/B tests, which compare two versions of a form, and the stated aim is "more qualified leads." The listing's verb for the tests is "plan."